A computer science student named Aiko has Java and Gradle installed and an empty home folder. She wants a Kotlin program that chats with Claude and calls tools on a separate server, but she does not know how to lay out the project.

The Kotlin track of the Model Context Protocol (MCP) "Build an MCP client" tutorial lets Gradle generate it. On macOS or Linux the commands are:

```bash
mkdir kotlin-mcp-client
cd kotlin-mcp-client
gradle init
```

On Windows, PowerShell uses `md kotlin-mcp-client` for the first step and the same two commands afterwards. When `gradle init` asks questions, Aiko selects **Application** as the project type and **Kotlin** as the programming language. If she would rather avoid the terminal, she can create the Kotlin application with the IntelliJ IDEA project wizard instead. Either way, the next step is replacing the contents of `build.gradle.kts`.